To learn what state a session or other resource is in after Anthropic notifies your endpoint, your code has to make a follow-up API request for that resource. The notification cannot supply the answer, since all it carries is an event type plus resource IDs. This design in Claude Managed Agents webhooks is called a thin payload: receive the event, then fetch.